A robotics manufacturer points its code-review agents at a firmware repository where interns, vendors and a few bots can all push changes. Until now, the team thought of the repository as material for the agent to read. With self-hosted Claude Managed Agents 0.20.0, part of it also directs the agent.

That release began telling agents to follow the skills found in a repository's `.claude/skills` directory. Skills are instructions for agents, so anyone who can commit to that directory can influence what an agent does in a session that uses the repository.

Every deployment whose sessions use Git repositories should therefore check who can commit to them. For the manufacturer, this means reviewing push access to the firmware repository before the maintenance window and narrowing it if the list includes untrusted parties.